**Keep or delete the Opus 5.5 "treat that answer as done" lines when migrating to Claude Fable 5.2?**

It depends on whether you want earlier answers revisited. These chat system prompt lines from Anthropic's Claude Opus 5.5 prompting guide tell the model to consider a previous answer complete and concentrate its thinking on the new message.

Omit them anywhere Claude Fable 5.2 should keep re-examining what it said before. In other settings, don't adopt them untested: check first whether the model still calls out its own mistakes with the lines in place. The reason for caution is Anthropic's testing at `high` effort, where the lines made Claude Fable 5.2 far less likely to point out errors in its earlier answers.